# Troubleshooting: WSL Code sessions under `allowedWorkspaceFolders`

These entries cover Claude Desktop on 3P (third-party) when the managed key `allowedWorkspaceFolders`, the list of folders Claude can use, is set and a Code session runs inside WSL.

**The session does not start.** A WSL session that starts under the list needs both bubblewrap and socat in the distro. The key turns on Claude Code's sandbox on macOS, and on Linux and WSL2 where those two programs work. Everywhere else, including Windows itself, only file tools follow the list.

**A `~` path matches a folder in Linux.** That is expected. Desktop checks the list inside the distro, where `~` also means the distro user's home.

**Shell commands can read the Windows drives.** The sandbox refuses most writes outside the list but not most reads, and the drives under `/mnt` are readable. Set `blockReadsOutsideWorkingDirectories` to hide them, apart from any `/mnt` folders you listed. Users can re-open them.

**Shell commands write outside the list with no prompt.** Look for settings that replace Desktop's session settings. Three kinds do:

1. Claude Code's server-managed settings
2. Managed settings in the distro
3. A Windows policy with `wslInheritsWindowsSettings`

When one of them is in force, the session can run with no sandbox, whether or not bubblewrap and socat are installed. Shell commands can then read the drives and write outside the listed folders, and Auto and bypass mode show no prompt. Setting `parentSettingsBehavior` to `merge` in whichever settings are in force keeps Desktop's settings in place, though the settings in force can still undo them.